# Operations runbook: monitoring a service built on the Claude Agent SDK for TypeScript

## Traces
Make sure that an OpenTelemetry trace context is active when the service calls the SDK. As of version 0.2.113, the SDK passes the caller's active context on to the Claude Code CLI subprocess, and the resulting spans are parented under your distributed trace.

## Transcript mirroring
The `sessionStore` option mirrors session transcripts to external storage. It was released as alpha in 0.2.113 for `query()` and the session helpers. Implementers work with `SessionStore`, `SessionKey` and `SessionStoreEntry`, can study `InMemorySessionStore` as the reference, and can move existing sessions over with `importSessionToStore()`.

Alert on failed batches. A failing `sessionStore.append()` batch produces an `SDKMirrorErrorMessage`. With `message` as an `SDKMessage` from the session:

```ts
if ('subtype' in message && message.subtype === 'mirror_error') {
  console.error('A transcript batch was not mirrored');
}
```

From 0.2.119, the message follows up to 3 retries, and the batch is dropped. For cleanup, `deleteSession()` (0.2.113) removes a session either from a `SessionStore` or from disk.

## API request markers
Enable `includePartialMessages` to get `{type:'system', subtype:'status', status:'requesting'}` before every API request in the stream. The `'requesting'` value joined `SDKStatus` in 0.2.108, and the message depends on that option being on.

## Memory activity
Version 0.2.105 exposed memory operations in two places: `memory_paths` on `system/init`, and a `system/memory_recall` event. Both were added so that SDK renderers can surface this activity, and a dashboard can consume them the same way.